**Do I need to spell out design requirements when I ask Claude for a presentation? My prompt today is just a topic and "make slides."**

Spell them out if you want the best result. Current Claude models, including Claude 4.6 and later, follow instructions closely when creating presentations, animations, and other visual documents, and the first attempt is usually usable as it stands. For the strongest output, name the design qualities you care about alongside the topic:

```text
Create a professional presentation on [topic]. Include thoughtful design elements,
visual hierarchy, and engaging animations where appropriate.
```

Replace `[topic]` with your subject, such as a quarterly product roadmap. The prompt requests three things beyond the content itself: considered design elements, a clear visual hierarchy, and animation in the places where it fits.